**Avoiding provider/hook misuse in a React Native Zoom app**

To rule out provider/hook misuse in a React Native app built on the Zoom Meeting SDK, a developer looks at how the components are nested. Each component that uses the SDK's hook needs the SDK's provider component around it. According to the troubleshooting guide in the Zoom plugin (anthropics/knowledge-work-plugins), the provider in question is `ZoomSDKProvider` and the hook whose callers it has to wrap is `useZoom()`.